**Our Anthropic managed organization on Google Cloud has a ZDR arrangement. Can we point those workloads at Claude Opus 5.6?**

Only if your organization qualifies. On Claude Models on Google Cloud (Anthropic managed), a zero data retention (ZDR) arrangement might not extend to every model. Claude Opus 5.6 belongs to a group called Covered Models, which require 30-day data retention unless your organization qualifies to use them under ZDR. Your Anthropic account representative can tell you whether it does.

If the answer is no, you have two options: leave the workloads that need ZDR on a model that doesn't have the 30-day requirement, or look at the other ways to use a Covered Model.